`guest_policy` is the setting of `anthropic_beta_claude_tag_slack_channel` that determines what Claude does in a channel while a Slack guest is in it. The resource belongs to the Anthropic Terraform provider and manages a Slack channel set up for Claude Tag. If the channel stores a policy of `restrict` and that policy is cleared, Claude can end up answering in the channel while a Slack guest is present.